Guessing how a team declares an incident would poison everything downstream, according to Anthropic's oncall-kit, so Claude must ask the human directly whether the convention is a thread, a per-incident channel, a pager object or a ticket. That question accompanies two others, posed after Claude posts the map of capabilities to connected tools: whether each binding is right, and which alert channels went undiscovered. Claude is told not to proceed past this point, which is the gate closing Phase 0 (Discover) of the kit's `oncall-setup` skill.